**Failed attempts to open a Claude artifact: logged or not? And do I get the reason?**

They are logged. `GET /v1/compliance/activities` in the Compliance API returns a `claude_artifact_access_failed` activity (`ClaudeArtifactAccessFailed` object) when an attempt to access an artifact failed. The details are conditional. `claude_artifact_id` holds the artifact's identifier when it is known, and `claude_artifact_version_id` holds the version the user tried to reach, also only when known. `reason` gives why access was denied, when a reason was recorded. All three are optional strings that can be null, so a record may not say which artifact was involved or why access was denied.